The operations engineer for a brewery's ordering agent plans to require approval for bulk hop purchases. The purchase tool is executed by an environment worker from a TypeScript SDK release that has not been updated in a while, and he wonders whether it will respect the new rule.

It may not. In Claude Managed Agents (beta), older environment workers can run denied calls, so the update to the latest SDK version comes before setting a policy on a custom tool. Environment workers in Python SDK 2.16.0, TypeScript SDK 1.16.0, Go SDK 2.17.0 and later act on each call's `evaluated_permission` (`allow`, `ask` or `deny`) just as the SDK tool runners do.

The upgraded worker does not approve anything on its own. For a purchase evaluated as `ask`, the brewery's application still sends the `user.tool_confirmation` event with `result` set to `"allow"` or `"deny"`.